Copying tokens around is something Kwame, a university budget officer, would rather avoid. He wants to log in through his browser and then keep asking Claude Desktop about his department's Denodo Virtual DataPort database without renewing anything by hand.

The OAuth Authorization Code flow in the Denodo MCP Connector fits that wish. The connector is a Claude marketplace extension that connects Claude Desktop to a running Denodo MCP Server, and this flow is the third of its three authentication modes. A browser window opens for Kwame to log in, and from then on the connector handles token refresh silently.

His IT colleague asks about the technical side, and the connector's listing answers that this mode "uses PKCE for public clients." The other two modes work differently: Basic Auth takes a username and password, and the OAuth bearer token mode takes a pasted static JWT.